**Q: Once you add in the wasted first attempts, doesn't escalating effort on Claude Opus 5.5 cost more than just running `high`?**

It came out cheaper, with those attempts counted. Anthropic computed the policy task by task from Claude Opus 5.5 runs on a SWE-bench Pro subset, using the benchmark's tests to detect failures. Starting at `low` and re-running failures at `high` solved about 97% of tasks for about $0.17 USD per task. Starting at `medium` also reached about 97%, for about $0.24 USD. Running everything at `high` solved 95.3% for $0.29 USD. Only 13% of tasks failed at `low`, and that policy cost a little over half the all-`high` price. The failed tasks do take two runs' worth of time.